**`dialogExpiry` set to `"never"` in Claude Code**

Setting `dialogExpiry` to `"never"` makes a non-interactive `claude -p` session keep cross-session messages held by the inbound default until the session ends, instead of dropping them at the deadline, which is five minutes by default. The inbound default is what Claude Code applies when no `crossSessionInbound` value is in effect. Messages held because `crossSessionInbound` is explicitly `hold` work differently: they have no expiry, and Claude Code hands them to Claude when an `accept` value later applies.